Organizations that want Anthropic to encrypt their Claude Platform data under a key they hold themselves can supply one from their own key management service. A team that runs its keys in AWS KMS can use that service, and Google Cloud KMS and Azure Key Vault are the other two supported choices. Anthropic's name for this arrangement is a customer-managed key (CMEK).